Giving a backup model its own system prompt or tool set isn't possible when the Claude API retries a refused request. Fields like `system`, `tools`, `tool_choice` and `messages` come from the original request as they are, and putting one on an entry yields a 400 error. What can vary per model is `speed`, `output_config`, `thinking` (though not with type `between_tools`), `max_tokens` and `model` itself, and those values affect only that entry's attempt. This is how entries of `fallbacks` work in the server-side fallback beta.